**Q: Here's what puzzles me. MYOB apparently hands over names and balances without contact details. How does Claude, running the invoice-chase skill, know who to write to, and what about people it can't find?**

MYOB returns customer names and what they owe, with no email address or phone number attached. The invoice-chase skill in Anthropic's Small Business plugin therefore tells Claude to match each name to a contact in Gmail, Microsoft 365 or the CRM before drafting. When no match exists, Claude is told to say so by name instead of quietly dropping those customers from the run. The skill's sample wording is "three customers on the list have no email on file".